**The `experimental-claude-tag-2026-10-21` beta and Terraform**

`experimental-claude-tag-2026-10-21` is the beta header of the Claude Tag API, which controls how Claude behaves in Slack and is open only to Claude Enterprise organizations. Anthropic's Terraform provider builds on this API. Its `anthropic_beta_claude_tag_*` resources send the Claude Tag API requests for you, so you can declare the settings of Slack channels and workspaces in configuration files and import settings that already exist.